Never take a `file_id` from an untrusted source and pass it into a Claude API request. The danger is that any request in a workspace is able to reference any file uploaded there, so a supplied ID could point to a file that the supplier should not reach. This follows from how the Files API scopes its files: the boundary is the workspace where the upload happened.